**Writing, reading and removing connector request blocks from Rust**

A connector request block is keyed by `directory_connector_id` at `/v1/organizations/connector_request_blocks/{directory_connector_id}`. Posting to that path writes the block and a `GET` reads it, each giving a `BetaConnectorRequestBlock`; a `DELETE` gives a `BetaDeletedConnectorRequestBlock`. The organization's blocks are listed as `Page<BetaConnectorRequestBlock>` from `GET /v1/organizations/connector_request_blocks`. The Anthropic Rust SDK calls the write method `set(ConnectorRequestBlockSetParams)` rather than `create`, alongside `retrieve(ConnectorRequestBlockRetrieveParams)`, `delete(ConnectorRequestBlockDeleteParams)` and `list(ConnectorRequestBlockListParams)`, on the beta resource `client.beta().organization().connector_request_blocks()`.

```rust
// params: ConnectorRequestBlockDeleteParams; returns BetaDeletedConnectorRequestBlock
client.beta().organization().connector_request_blocks().delete(params).await
```